The error `This organization doesn't allow signing in without an API key` can appear when you run `ant auth login --profile admin --admin` to get admin access with the `ant` CLI. Administration is still possible, with one limit: the fallback token handles organization management only and has no ability to call Claude. To obtain it, repeat the sign-in and token export commands, swapping the `--admin` flag for `--scope "org:admin"`.